Document types for Claude API citations come in a fixed set of three: plain text, PDF and custom content. Citations are the passages that the API returns as support for Claude's claims, and the type decides three things about them. It sets the material that fits: prose, PDF files with text, or lists, transcripts and special formatting. It sets the chunking, meaning how the document is split into citable pieces: sentences for plain text and PDF, nothing additional for custom content. It also sets the location format: character indices, page numbers or block indices, in that order.